`session` is a skill in the law-student plugin of Anthropic's claude-for-legal GitHub repository. It runs a focused study session of N questions on a single subject, where N is a number the student chooses. The material can take one of three forms: MBE (Multistate Bar Examination) questions, essays or flashcards. Besides asking the questions, the skill tracks how the student performs and updates the student's study plan.